When a Redo merchant working in Claude needs to act on a return, seven actions fall to one skill: accepting, rejecting, refunding, restocking, approving, closing and reopening. The same skill handles the question of why a particular return can't be processed, and its steps include locating the return and confirming each item. In the Redo plugin for Claude, this skill is named `redo-process-return`.